Research surveys conducted with people on the Claude Free, Pro and Max plans are run through a tool called Anthropic Interviewer. Its availability stops at those three plans for now. Anthropic's commercial offerings, such as Claude for Work and the Anthropic API, do not currently include it. Someone who asks whether the survey tool can be reached through the API or through Claude for Work should be told that, at present, it cannot.